The SonarQube plugin for Claude, made by SonarSource, can be used in two ways once setup with `/sonarqube:integrate` is done. Users can run slash commands, such as the one that checks quality gates:

```
/sonarqube:quality-gate
```

They can also interact in natural language, with prompts like "analyze my code for issues," "show open SonarQube findings," or "check my coverage."